# Annotated listing: a helper that always charges the customer

A product that uses Linked billing (beta, on the Claude API) can route customer-paid traffic through one Python function. The client is configured as your operator service account, which sends every request made for a customer.

```python
client = anthropic.Anthropic()

def ask_on_customer_bill(profile_id, prompt):
    return client.beta.messages.create(                       # A
        model="claude-opus-5-6",
        max_tokens=1024,
        messages=[{"role": "user", "content": prompt}],
        betas=["user-profiles-billing-2026-10-01"],           # B
        user_profile_id=profile_id,                           # C
        billing_policy={"type": "billing_policy", "bill_to": "user_profile"},  # D
    )

message = ask_on_customer_bill("uprof_01HV9Z", "Hello, Claude")
```

**A.** The call goes through the beta client, `client.beta.messages`.

**B.** Any request that carries `billing_policy` needs this beta header.

**C.** A user profile is your record of a customer on the platform, and it holds the connection created when that customer approved your app. The SDK turns this parameter into the `anthropic-user-profile-id` header. The header decides whose usage the request counts in, regardless of who pays.

**D.** This body field moves the charge to the customer whose connection the named profile holds. The outcome is then a charge to the customer or a refusal. The Claude API never falls back to billing you.

Line C is the dangerous one. The function bills whichever profile it receives. If a caller passes the ID of some other linked customer, that customer's Claude organization is charged, and no error reports the mistake. Callers have to confirm, for each request, that `profile_id` belongs to the customer being served.

Running this helper in development is not free. A test customer, a second Claude organization of your own, pays real money for these requests just as a production customer does.